`workday-agent-dialogue` is a skill in Sana from Workday, the Claude marketplace plugin for getting answers and taking action in Workday. It applies at one moment: after Workday routing has already selected an agent, and before the message to that agent is sent. The skill tells Claude to batch related parts into one message and to confirm an agent write with the user.